Meeting notes, transcripts, emails and calendar events can be brought directly into Claude Code through a plugin. The entry in the Claude plugin marketplace that offers this labels itself a conversational context integration, meaning that it supplies Claude Code with records of a user's meetings and correspondence. That plugin is named Circleback.